Marta runs IT for a design agency. She pushed one Claude Code policy to laptops through device management and saved another in the claude.ai console, and she wants to predict which one wins.

Server-managed settings (the console policy, on Team and Enterprise plans) rank above endpoint-managed settings (MDM or a managed settings file). By default, Claude Code selects one managed source and reads most keys from it. Per-key exceptions include:

- Cross-source lock keys, a small set such as the sandbox allowlist locks
- The `env` block
- `allowedProviders`, where a machine-set list and a server-managed list combine (v2.1.285 or later)
- Login keys such as `forceLoginOrgUUID` and `forceLoginGatewayUrl`
- `customHeadersHelper`, `enforceAnthropicSignIn` and `allowedAdminConsoleOrgUUIDs`

Marta can run `/status` on a laptop to see the active managed source, then check these keys separately.